Defining an agent as files is how the Linear × Claude Managed Agents quickstart in claude-quickstarts works. The system prompt is the prose of `agents/linear-assistant.md`, the configuration is that file's frontmatter, and the environment sits in `environments/linear-assistant.yaml`. Nothing is created until the user approves a displayed plan; afterwards the IDs of the agent and environment land in `claude-lock.json`. The command that does all of this is `ant apply`.